**I remember the last `event_id` and `index` I saw before a Claude Managed Agents thread stream disconnected. How do I resume the preview deltas from that point?**

You can't resume them. Live-preview deltas (the `event_delta` events carrying incremental text) are delivered only to the connection that opted in with `event_deltas[]`, and only while that connection is open. Reconnecting replays nothing, and there is no way to re-request the deltas you missed. Thread streams get no special treatment here: the rule holds for the session-level stream and for each thread stream alike. The reply text is recovered through the buffered `agent.message`, which is the authoritative record. After a drop, open a new stream, fetch event history to cover the gap, and dedupe by event ID. The history returns any buffered events emitted while you were disconnected.